After a tool is withdrawn, can its definition be trimmed from the conversation? The author of an astronomy-club assistant wants to do that for a telescope-booking tool that was needed for only three turns.

On the Claude API with the beta `inline-tools-2026-09-15`, the definition message should stay. The `role: "system"` message holding the `tool_addition` is part of the history. Preserved thinking checks that the conversation before a replayed `thinking` block is unchanged, and rewording or deleting that message is an edit like any other. Withdrawal is done by appending a `tool_removal`, and replacement by appending a new definition, with the old message left in place.

This affects headers too. Since the definition remains after the tool is replaced or withdrawn, any beta header that its dated tool `type` needs goes on every later request of the conversation.